**IAM permissions are granted and federation is on. That's the whole prerequisite list for Claude Platform on AWS, right?**

Not quite. Three more items sit alongside IAM permissions and outbound web identity federation:

1. An active AWS account with a subscription to Claude Platform on AWS.
2. The AWS CLI, installed and configured.
3. A workspace ID.

You create the workspace from the AWS Console once account setup is complete. Its ID then appears in two places: under **Workspaces** in the Claude Console, and in the **Workspaces** section of the Claude Platform on AWS service page in the AWS Console. Workspace IDs start with `wrkspc_`, followed by an alphanumeric identifier.